**Config parity: five items to diff**

Config parity between an eval and production is verified by diffing the eval's setup against what actually ships in the Claude API application. The comparison covers five items:

1. The system prompt
2. The tool definitions
3. The model version
4. The sampling parameters
5. The scaffolding

A difference in any of them means that the eval config does not match the production config.